A marketplace seller's helper, running `claude-opus-5-6`, reads buyer messages in a signed-in browser and can click the refund button. One message contains a paragraph addressed to the agent instead of the seller.

With the browser toolset, in beta in Anthropic's Python and TypeScript SDKs, the next action of `claude-opus-5-6` depends on the pages it reads. A page, or text injected into one, can attempt to reach internal services, pull files off the host, or trigger actions with real effects. A signed-in browser isn't a throwaway one, so all six safety steps come first:

1. Write a URL policy for `navigate`.
2. Intercept requests in the driver.
3. Put egress policy on the container.
4. Confine uploads and downloads, or leave uploads off.
5. Gate consequential actions with `confirm`.
6. Isolate the browser host in a dedicated container or VM per session.

Anthropic's precautions under Security considerations apply as well.